# Troubleshooting: "The block is bound to a different conversation" on Claude Fable 5.2

**Symptom.** A Messages API request to `claude-fable-5-2` returns a 400 error like this one:

```text
messages.5.content.0: Invalid `signature` in `thinking` block. The block is bound to a different conversation. Remove the block, or set `thinking.block_binding.prefix_mismatch_behavior` to "drop_block". That setting requires the `thinking-binding-controls-2026-08-01` value in the `anthropic-beta` header.
```

**Cause.** Claude Fable 5.2 runs a prefix check on each request to catch edits to a conversation. Once your code alters `system`, `tools`, or an earlier message, the thinking that already follows the alteration is invalid, and sending it back fails the check.

**Who sees it.** Look at code that assembles the `messages` array itself. Where Claude Code, claude.ai, Claude Managed Agents, or the Claude Agent SDK manages the history, nothing changes. A conversation begun on Claude Fable 5.1 or Claude Opus 5.5 may continue on Claude Fable 5.2, but it can hit this error if one of those three parts was changed.

**An easily missed trigger.** The advisor tool (beta) names its advisor model in a tool definition. Switching that `model` to `claude-fable-5-2` or `claude-mythos-5-2` edits `tools`, so make the switch in new conversations.

**What won't help.** Resending the identical body produces the same error.

**What to do.** Find and fix the edit. While you work on it, `prefix_mismatch_behavior` set to `"drop_block"`, with the beta header named in the message, discards the affected blocks and lets the request continue without that reasoning. Dropping blocks can raise output tokens, so keep it temporary. The default, `"error"`, suits production when a mismatch can only mean a bug in your code.